**Which server and tool did Claude Code call?**

For Claude Code or Cowork running on a user's machine, the server and the tool behind a connector call can be read from the call's name. The Compliance API, offered to Claude Enterprise organizations, reshapes MCP activity and most (not all) server tool activity into ordinary `tool_use` and `tool_result` blocks in the local session transcript. Because these two products invoke every connector tool under a name of its own, the `tool_use` block's `name` takes the form `mcp__<server>__<tool>`.